`workflows` is the member of a `multiagent_20261001` block that controls dynamic workflows on a Claude Managed Agents agent (beta). A workflow run handles work with many pieces, such as hundreds of documents. The feature is on unless the member is set to `{"type": "disabled"}`. To keep it on, write `{"type": "enabled"}` and add a line to the `system` prompt saying when to start a run. In Python:

```python
system="For a change across many files, start a workflow run that reviews them in parallel.",
multiagent={"type": "multiagent_20261001", "workflows": {"type": "enabled"}},
```

Disabling fits an agent whose cost has to stay down.